Following a coworker's advice, an office manager looks for the setting that makes Claude ask before changing anything in Outlook, but her conversation doesn't show it. Her message box displays **Chat** and **Cowork**, and she started in **Chat**. In that case a **Chat** conversation has no **Permission mode**, the setting that offers **Manual** and **Auto**. Claude instead follows the Microsoft 365 connector's **Tool permissions** there. To control changes in those conversations, she goes to her connectors at claude.ai/customize/connectors/yours, selects **Microsoft 365**, and finds **Tool permissions**. She selects **Needs approval** for the tools that make changes, such as sending mail, or **Blocked** for any tool she wants turned off. On Team and Enterprise plans, an Owner or Primary Owner can limit such choices.